**Questions and answers on noise and repeats when timing Claude API changes**

*Can I compare today's timing with last week's number?*
No. Latency varies with traffic load and time of day. Time the current setup and the changed setup within one run, give them identical tasks, and interleave them. Send the requests from a client that sees what production sees, and keep the prompt cache warm.

*How do I know how much variation is just noise?*
Put the unchanged setup through the eval (the project's quality-scored task set) two times. However far apart those two runs land is your noise.

*My change improved the wait by less than that gap. Did it do nothing?*
You can't say so. A difference that falls inside the noise is reported as "can't tell". That is a valid result, and it is a different statement from "no change": the measurement was unable to resolve an effect either way.

*Repeating the full eval is more than my budget allows. What then?*
Repeat on a slice of the eval instead. Present what you find as a direction, such as "faster" or "slower", and do not present it as a number.

*I only ran the comparison once. Is it worth reporting?*
Yes, provided you say that one run is indicative only. Every before-and-after figure should carry the number of tasks and the number of runs that produced it, so a reader can judge how much weight it bears.